**Signature verification and operational semantics for an AI security server**

Signature verification and operational semantics are two parts of building an AI security server for Inference hooks, alongside the request and verdict schemas. The AI security server is the HTTPS endpoint that returns allow or deny verdicts for a Claude Enterprise organization. Signature verification means checking the signature on incoming requests, which are signed with the organization's signing secret. Operational semantics concern how Inference hooks behave while running. After the secret is rotated, no request carries both signatures, and requests signed with the previous secret can still arrive briefly.